In a smart-home controller written for Claude Opus 4.1, users watch a long automation script appear as the model fills in a tool call. A hand-rolled string splitter reads the arguments, and room names are compared character for character. The controller is moving to Claude Fable 5.2.

The live display relied on the `fine-grained-tool-streaming-2025-05-14` beta header. Code from Claude Opus 4.5 or earlier removes that header and turns on fine-grained streaming for each user-defined tool that needs it, here the script tool. The same group replaces custom parsing of tool input with a standard JSON parser.

Code from Claude Opus 4.1 or earlier that matches a tool call's string parameters exactly must also allow for trailing newlines. In Python:

```python
args = json.loads(raw_tool_input)
if args["room"].rstrip("\n") == "kitchen":
    run_kitchen_scene()
```